# Troubleshooting Seedance 2.0 R2V output in QuickDesign

The QuickDesign skill, found in the quickdesign plugin in the anthropics/claude-plugins-community repository, records several failure modes of Seedance 2.0 Reference-to-Video (R2V). The table matches each symptom to the skill's explanation and remedy.

| Symptom | Cause, per the skill | Remedy |
|---|---|---|
| The speaker's voice changes between segments. | Native audio is on by default, and every segment generates a new voice character unless it is locked. | Always pass segment 1's extracted audio with `--reference-audio`; the prompt can call it `@Audio1`. |
| Garbled captions appear in the picture. | Quoted speech makes the model burn in hallucinated captions with partial sentences, paraphrased words or wrong timing. | Always include `No subtitles or on-screen text.` For wanted captions, run `quickdesign video subtitle` after generation, which uses real ASR (automatic speech recognition). |
| Movement feels mechanical. | Camera verbs such as "pans across", "static hold" or "slowly zooms in" override the breathing, gestures and head turns the model produces unprompted. | Remove the camera-motion verbs. |
| A wordmark, a hallmark like "925", a model number or a care label disappears. | The model has no obligation to preserve product text pixel-faithfully across motion. | Make the text legible in the source banana edit or first-frame reference, name it in the prompt, and inspect the first and last rendered frames. |
| A job costs more than computed. | With a cold registry cache, the BFF runtime occasionally uses the legacy `(duration/5) × 200` in place of `per_second × duration`, so a 12-second 1080p job shows 480cr where 12s × 21cr/s gives 252cr. | Compare `token_cost` from `quickdesign video status seedance <reqId>` with the registry figure. |

The skill classes the cost discrepancy as a known bug in the BFF, not in the CLI.